**Q: Two small Claude Code questions: how do I see which plugins I have installed, and how do I copy a `/btw` answer without losing its formatting?**

Both were addressed in Claude Code 2.1.163. That version added the `/plugin list` command, which lists your installed plugins. It accepts two filters, `--enabled` and `--disabled`, to narrow the list:

```
/plugin list
/plugin list --enabled
/plugin list --disabled
```

For the second question, the same release gave `/btw` a "c to copy" shortcut. Pressing `c` copies the raw markdown of the answer to the clipboard, so its formatting is preserved when you paste it somewhere else.